Cleanup code makes up a surprising share of a wedding-seating planner's backend. Its developer sends the guest list, the venue notes and the family's requests as opening messages, and he wrote a rollback routine in case only some of them get through.

With `initial_events` in Claude Managed Agents (beta), the partial state he guards against does not occur. Validation of the events passed at session creation is all-or-nothing: if any event fails, the whole request is rejected and no session is created, so nothing remains to roll back.

When the request succeeds, every event has been validated and persisted before the create response returns, in list order and with a server-assigned ID. The result is exactly as if he had posted each one to the send events endpoint immediately after creation, and the per-event content rules are the same as on that endpoint. His error handler only needs to fix the bad event and resend.